A question about proactive notification of a task's status or completion in the Model Context Protocol (MCP) is not one that the Agents Interest Group owns, and the same holds for Tasks, callback mechanisms, and general event delivery. The Agents Interest Group contributes use cases and requirements on these topics as input. Ownership sits with the Tasks and Events WG (Working Group).